The maker of a 3D-printing troubleshooter keeps a full archive of each chat and sends Claude a lighter copy with the oldest reasoning removed. When a print fails twice, the code "helps" by putting that archived reasoning back.

On Claude API models with preserved thinking, such as Claude Sonnet 5.6, three rules apply to omitted thinking blocks:

- An omitted block stays omitted for the rest of the conversation, so the restore step has to go.
- Thinking blocks that sit side by side in one turn, with no other block separating them, are checked as a set. Send the whole set or none of it.
- A turn with an open tool call, such as a printer status check awaiting its result, should go back with its thinking. Claude then completes that round with its reasoning available.